**"Manual" permission mode in Claude Code**

"Manual" became the name of the permission mode previously called "default" in Claude Code 2.1.200 (July 3, 2026). The rename applied across the CLI, the `--help` output, VS Code and JetBrains. Both new spellings below were accepted alongside `default`, so the older value kept working.

```
--permission-mode manual
```

```
"defaultMode": "manual"
```